**A 409 that mentions decryption**

Late in his shift, an on-call engineer named Malik sees a request fail with HTTP status 409. The request names one of his team's custom skills, and he cannot tell whether the fault lies in his code or somewhere else.

The error code in the response settles it. In the Claude platform's Skills API, status 409 goes with this code:

```
error_code: "skill_read_blocked_undecryptable"
```

The error `skill_read_blocked_undecryptable` means that a custom skill named in the request is stored under an encryption key state that the workspace cannot currently decrypt. The problem it reports concerns how that skill is stored and what the workspace is able to decrypt at that moment. In his incident notes, Malik can record the 409 status, the exact error code, and which custom skill the request named.